**Q: I ran the removal for standard Claude Desktop on a Windows device, but the package still shows up. Should I get everyone to log off to clear it, or just install the offline package over it?**

Neither. After you remove the standard package of Claude Desktop on third-party (3P), you verify the removal by listing the installed packages again:

```powershell
Get-AppxPackage -AllUsers -Name Claude
```

When that output still includes a package, stop there. Don't provision the offline package, and don't have users sign out. Contact your Anthropic representative. Keep people from signing in or restarting the device too, since that restriction lasts until provisioning succeeds. When the command lists no package, the next step is to provision the offline `.msix` right away.